Removing every resource ID from the picture is how you find the reason for an uncoded `404` in the Claude Tag API, a Claude Enterprise beta. Reuse the same key and headers on a request that names nothing. Success with `200` sends you back to correct the IDs you originally sent, remembering that an Enterprise Grid workspace that hasn't been set up also yields `404`. A repeated `404` points at the beta header or at API enablement for your organization. Some different status is its own error, to be resolved before anything else. The request for this test is listing your workspaces, unfiltered.